**Q: Org-wide spend report for Claude Enterprise. One request enough?**

Don't count on it. The Spend Limits API and the Usage and Cost Analytics API both split results into pages, and both use an opaque cursor, a token that you hand back as received to get the next page. A single response may hold only part of your organization.

For full coverage, set `limit` explicitly on the request and continue until you have read every page. In Python, pending increase requests can be listed with `limit=100`, for example:

```python
client = anthropic.Anthropic()

increase_requests = client.beta.organization.spend_limits.increase_requests.list(
    status=["pending"], limit=100
)
```

Apply the same habit to cost queries, where `limit=1000` is a workable setting.